# Questions and Answers About Using Keel in Claude

**What is Keel?**
Keel is a Claude marketplace plugin for building and backtesting strategies for Hyperliquid crypto perpetual futures (perps). Backtesting means testing a strategy on historical data.

**How does a user create or change a strategy?**
Keel's listing says users build and edit strategies by describing them. The plugin's strategy tools are `keel_strategy_compose`, `keel_strategy_diff`, `keel_strategy_fork` and `keel_strategy_get`. Strategies are made from Keel's components, and the component tools are `keel_components_compose_help`, `keel_components_detail_batch` and `keel_components_search`.

**Is it necessary to begin from nothing?**
No. A user can take a verified strategy from the Keel library as the starting point.

**What can a user do once a strategy exists?**
The user can backtest it, compare runs side by side, keep notes on it, and share a result by link. For strategies the user runs in Keel, the plugin also shows how they are doing.

**Who can see the work?**
Keel states that whatever a user creates remains in that user's Keel workspace. In the listing's words, "Nothing is public unless you share it."

**Which tools concern status, help and feedback?**
Six further names appear in the plugin's tool list: `keel_status`, `keel_plan_status`, `keel_ownership_status`, `keel_doctor`, `keel_help` and `keel_feedback`.